Building with Claude on AWS involves a choice among three offerings. Claude Platform on AWS is one of them, and Amazon Bedrock appears in two forms, named Amazon Bedrock and Amazon Bedrock (bedrock-runtime). Whichever a developer picks, direct prompting works with every Claude model, because all three support the Messages API for all models.